One engineer on a cinema-showtimes app moves to a remote role on another project, and her home network isn't among the company's trusted addresses. Her nightly Cowork scheduled task still starts every evening, and her manager wants only her runs to stop.

The Claude Enterprise IP allowlist (beta) keeps users on unlisted networks out of the covered apps, but a blocked user's cloud scheduled tasks go on starting runs with no time limit. She can't open or change them in the Claude apps from outside the list.

Two actions stop new runs for a single user:

- Remove the user from the organization.
- Take away any custom roles that give the user the scheduled tasks permission.

Because she is staying at the company, the second option fits. Every custom role that grants her that permission has to go.